Beatriz builds a booking service whose local stack starts with `docker compose up`. Since she isolated Claude Code's shell commands, that tool no longer works when Claude runs it, and she has been switching isolation off for entire sessions.

Claude Code's `sandbox.excludedCommands` setting is narrower. It is an array of command patterns naming commands to run outside the sandbox, such as tools that don't work under it. It is unset by default, so nothing is excluded.

```json
{
  "sandbox": {
    "excludedCommands": ["docker compose *"]
  }
}
```

The rest of Claude's Bash commands remain sandboxed. Beatriz needs to know the cost, because this list isn't a security boundary. An excluded command still goes through the regular permission flow, but it can run unsandboxed with the same access to files, credentials, and hosts that she has. Some call shapes also stay sandboxed despite a matching entry.